Hotel housekeeping software lets each property keep whichever Claude model it started with. A new "end-of-shift summary" has Claude check every room's status from one script and list only unfinished rooms. The developer needs to know which properties must upgrade first.

The summary uses programmatic tool calling: Claude writes code that calls the room tool in a code execution container, on the Messages API with tool version `code_execution_20260120` or later.

The lowest listed versions are Claude Opus 4.5 in the Opus family, Claude Sonnet 4.6 in the Sonnet family, and Claude Haiku 5.5 in the Haiku family. Those floors are the same on the Claude API, Claude Platform on AWS, Claude Models on Google Cloud (Anthropic managed), and Microsoft Foundry (hosted on Anthropic). Properties on Claude Haiku 4.5 need a change: that model accepts the tool version but doesn't support programmatic tool calling.